`Environments.New`, reached through `client.Beta` in the Anthropic Go SDK, creates a Claude Managed Agents environment. Its arguments are a context and an `anthropic.BetaEnvironmentNewParams` holding `Name` and `Config`. Two values come back, the environment and an error. Below, `config` is an `anthropic.BetaEnvironmentNewParamsConfigUnion` built beforehand.

```go
ctx := context.Background()
environment, err := client.Beta.Environments.New(ctx, anthropic.BetaEnvironmentNewParams{
    Name:   "my-dev-env",
    Config: config,
})
if err != nil {
    panic(err)
}
fmt.Println(environment.ID) // env_...
```